DataHub's MCP server, the core of the DataHub plugin in the Claude marketplace, is described in its listing as giving AI agents the enterprise context they need to work with an organization's data. The listing closes its description of the server with a one-line characterization, calling it "the context layer that makes AI agents enterprise-ready." Both statements are DataHub's listing's own claims about the product.